**Worked example: a workspace team joins an existing telemetry destination on Claude Platform on AWS**

The search team owns one workspace and wants its telemetry sent to a telemetry destination that the platform team already runs. Claude Platform on AWS authorizes each API route with an AWS IAM action in the `aws-external-anthropic` namespace, so the job is to pick the smallest set of actions.

*Step 1: joining and leaving.* `AddTelemetryDestinationWorkspace` covers `POST /v1/organizations/telemetry_destinations/{id}/workspaces/{workspace_id}`, and `RemoveTelemetryDestinationWorkspace` covers `DELETE` on that route. Each applies to the workspace named in the route. They work only when the destination's **Workspaces** option is **Selected**.

*Step 2: finding the destination.* The seven other telemetry destination actions are account-scoped. A workspace ARN on them has no effect, so the read actions go in a statement with `Resource: "*"`:

```json
{
  "Effect": "Allow",
  "Action": [
    "aws-external-anthropic:ListAccountTelemetryDestinations",
    "aws-external-anthropic:GetAccountTelemetryDestination",
    "aws-external-anthropic:ListAccountTelemetryDestinationWorkspaces"
  ],
  "Resource": "*"
}
```

In order, these authorize `GET /v1/organizations/telemetry_destinations`, `GET` on `/{id}`, and `GET` on `/{id}/workspaces`.

*Step 3: what stays with the platform team.* `CreateAccountTelemetryDestination` (`POST` on the collection) and `UpdateAccountTelemetryDestination` (`POST /{id}`) are withheld. One destination can export telemetry from all of the organization's workspaces in all regions, so those two actions belong only to principals trusted with the whole of it. The search team also has no need here for `DeleteAccountTelemetryDestination` (`DELETE /{id}`) or `TestAccountTelemetryDestination` (`POST /{id}/test`).

*A variation.* If the destination used an **All except** list, the actions from step 1 would not apply. Editing that list takes `UpdateAccountTelemetryDestination`, so the search team would ask the platform team to make the change.